Claude Code is used by all of Pendo's engineers, according to Zain Lakhani, the company's Chief AI Officer, and he said its use "goes well beyond engineering." Pendo, which provides product analytics and AI tools, arranged access so that everyone can code inside Claude Code through a virtual desktop. Lakhani described this setup in Anthropic's customer Q&A with Pendo when asked how the company uses Claude internally.